`assetFifoCostBasis` and `totalProfitLoss` are top-level shortcut fields in TRES Finance `assetBalance` results. As the tres-cost-basis skill in the TRES Finance plugin for Claude Code explains them, `assetFifoCostBasis` is the total cost basis for the asset-wallet pair and `totalProfitLoss` is the total realized P&L. The full detail lives in the nested `costBasis` object, which is null if cost basis has not been calculated.

```graphql
results {
  assetFifoCostBasis
  totalProfitLoss
  costBasis { totalCost totalRealizedGains }
}
```